**Seeing existing workspaces and adding new ones on the Claude platform**

An organization that wants to see which workspaces it has, or to add another, can do both through the Claude platform's Workspaces API (reference documentation at platform.claude.com). Viewing them takes a GET request, and adding one takes a POST request. Both go to one address, `/v1/organizations/workspaces`. The GET form is named List Workspaces, and the POST form is named Create Workspace.

```
GET /v1/organizations/workspaces
```

```
POST /v1/organizations/workspaces
```